An organization can have a network rule that blocks requests to a host or requires approval for them. That rule also affects Claude Tag Bundle credentials, the secrets that a Bundle holds for outside services. When a request to the beta Create Bundle Credential endpoint includes a host under a rule of either kind, the response has status 400 and its `error.details.error_code` is `credential_host_restricted`.